**Q: We use IdP-managed auth, so I thought refused-assertion reason codes could never apply to us. Why am I seeing "connector_on_tunnel"?**

That code is the exception. On the Compliance API's `mcp_server_managed_auth_token_exchanged` activity, the `error_subtype` reason codes for refused identity assertions occur with Claude-issued auth, where Claude issues the assertion. "connector_on_tunnel" can also occur with IdP-managed auth, where your organization's identity provider issues it (`managed_auth_mode` "sso").

The code means that enterprise managed authorization (auto-connect) is not available at the MCP server's URL. One example cause is that the server is reached through an MCP tunnel. The reason lies with the server's URL, so that is what to check first.